# How to Find Out Which Organization a Claude API Key Belongs To

When you hold a Claude API key and need to know its organization, send that key to the Get Current Organization endpoint, `GET /v1/organizations/me`. The response contains the organization's ID and its name.

**Step 1: Make the key available.** The command below reads the key from an environment variable called `ANTHROPIC_API_KEY`, so set that variable to the key you want to check.

**Step 2: Send the request with curl.**

```bash
curl https://api.anthropic.com/v1/organizations/me \
    -H 'anthropic-version: 2026-10-21' \
    -H "Authorization: Bearer $ANTHROPIC_API_KEY"
```

Two headers appear here. The `Authorization` header carries the API key as a Bearer token, meaning the word `Bearer` followed by the key. The other header, `anthropic-version`, is the single header listed for this endpoint, and it is an optional string. This command sets it to `2026-10-21`.

**Step 3: Read the result.** A successful call returns status 200 with a JSON body like this one:

```json
{
  "id": "12345678-1234-5678-1234-567812345678",
  "name": "Organization Name",
  "type": "organization"
}
```

The value under `name` is what the organization is called, and the value under `id` is its ID. Together they answer the question of whose key you have.

**Checking several keys.** The endpoint describes the organization associated with the key that authenticated the request. To check a second key, change the value of `ANTHROPIC_API_KEY` and run the same command again.